A follow-up to a mixed `tool_use` response (client tool calls plus a waiting server tool) in the Claude Messages API has four fixed parts: the earlier messages, the response's `content` unchanged as an `assistant` message, a user message of `tool_result` blocks, and the same `tools` array. Add the container ID if the response includes a `container`, and the same `mcp_servers` if the waiting block is `mcp_tool_use`. Applying these steps to every `tool_use` response removes the need to detect waiting server tools. Resumable Messages (beta) has its own steps.